**Q: If I pass a bad model ID to the Agent SDK's `setModel()`, do I only find out when the next request fails?**

With Claude Code v2.1.268 or later, you find out at the switch. For `setModel()`, or an app such as the Desktop app, Claude Code confirms the ID with your provider the first time the session switches to it. This happens on every provider, and an ID the provider doesn't offer is refused right then. The exception is an ID Claude Code accepts locally, as it does for your custom model option.

Remote Control differs: for a switch from a connected device on the Anthropic API, Claude Code checks the value locally and sends no request.